Sprint throughput and time-to-completion are two of the measures of agentic coding's impact in Anthropic's guide "Scaling agentic coding across your organization". For sprint throughput, the guide says that teams with mature DevOps practices correlate agentic coding adoption with feature delivery speed. Time-to-completion means tracking how long standard tasks take before adoption and how long they take after it.